**When the server closes a subagent's call with no result in sight**

Sometimes the only trace of a closed subagent tool call in a Claude Managed Agents (beta) session stream is a thread status event. Anthropic's Python reference tool loop, for `anthropic` 2.19.0 or later on Python 3.11 or later, reads two of them as a signal to forget that thread's calls: `session.thread_status_terminated`, and `session.thread_status_idle` with a stop reason other than `requires_action`. A thread idling with `requires_action` keeps its calls. The ones to remove are found by `session_thread_id`:

```python
for call in list(calls.values()):
    if call.session_thread_id == thread_id:
        del calls[call.id]
```